**My app never edits history, I've checked. Platform team runs a proxy in front of the Claude API, though. How do I tell if it's the culprit for invalid thinking blocks?**

Compare what the proxy sends to the Claude API with what your code sent to the proxy. On models with preserved thinking, such as `claude-sonnet-5-5`, the prefix check fails when content before a thinking block changes, and the API sees only the request that reaches it. Look at `system`, `tools`, `messages`, and whether thinking blocks were left out or moved. The same approach applies to any library you don't own that sits in between.

If they differ, send the maintainer to Anthropic's guidance on libraries, proxies, and gateways. A proxy can also remove the `anthropic-beta` header, in which case the error keeps asking for it.